The parser in a warehouse stock bot assumes that each Claude API response opens with reasoning. It reads the first content block as a `thinking` block, and it crashes on some lookups where the first block is a tool call or plain text.

The assumption is the bug. In a tool loop, where Claude calls a tool and the application returns the result, Claude decides anew on each request whether thinking is needed. With adaptive thinking, which follows what the request calls for, the `thinking` block ahead of a `tool_use` block can be absent. So can the one that would follow a `tool_result`.

The fix is to check each block's `type` and treat thinking as optional at both points in the loop. When thinking blocks are present in a message that calls a tool, the bot sends them back unchanged along with the rest of that assistant message.